**Q: Edge case on the Claude apps gateway: with `input_tagging: last_message`, what gets tagged if there's no new user text? And does a tool call reset what counts as "last"?**

With `last_message`, the gateway puts Amazon Bedrock guardrail input tags on the `user` messages since Claude's last reply. If those messages hold no text to tag, it tags the mid-conversation system messages since that reply instead.

On your second point, yes: a tool call counts as a reply, so after Claude calls a tool, the gateway looks at what has come since that call. The `input_tagging` key sits in a Bedrock upstream's `guardrail` block in `gateway.yaml` and requires Claude Code v2.1.316 or later on the gateway server.